An inspector may one day ask a trial's data manager for everything recorded about a single participant, and averages won't answer that. Under Section 9.4.8 of the Step 4 reference in Anthropic's clinical-trial-protocol skill, individual participant data are listed in appendices rather than summarized in tables.

The listings cover demographics; all adverse events (AEs), with separate listings for serious AEs (SAEs), AEs leading to discontinuation, and deaths with narratives; concomitant medications, meaning all medications taken during the study; laboratory data with the CTCAE severity grade; efficacy endpoint values; and protocol deviations. They are sorted by treatment group, then subject ID, then visit or date. The skill gives three purposes: the listings support the summary tables and analyses, they are available for regulatory inspection, and they let reviewers identify patterns in individual participants.